A warehouse worker starting a new job is handed an official form and cannot tell what half of the boxes are asking for. He would like each one explained, and then he wants a finished copy that he can sign.

The Basic Docs plugin on the Claude marketplace describes four steps for this. According to its listing, Claude finds the form, explains each box in the agency's own words, fills it with what the person says, and gives a link where the person can check, sign and download the PDF. The entries come from his own answers, and he reviews them before signing.

Two limits are stated in the same listing. Basic Docs is "Not legal advice, and it hands nothing in." The worker still has to deliver the signed form himself.